Cleaning up old configuration, an operations analyst named Ravi finds several encryption key records in his company's Anthropic organization. He needs to know which ones are still in use before he removes any.

The read-only `attachment` attribute of `anthropic_external_key`, in the Anthropic Terraform provider, gives the answer. Its nested schema has `attached` and `unattached`, and it reports whether any workspace uses the config to encrypt its data.

The count includes live workspaces and archived ones, because an archived workspace's data remains encrypted under the config. Deleted workspaces are excluded. A config can therefore show as attached even when every workspace that used it has been archived.

Only an attached config is used by the encryption path. An `unattached` config is inert and can be deleted, so those are the ones that Ravi can remove.